`var.organization_id` is how the organization ID reaches the Anthropic Terraform provider (beta) on the Claude API. The provider takes `organization_id` from its provider block and from nowhere else, so the configuration declares a string variable and hands it to that block:

```hcl
variable "organization_id" {
  type = string
}

provider "anthropic" {
  organization_id = var.organization_id
}
```

The value itself comes from the environment variable `TF_VAR_organization_id`.